**What Claude Code does with a model ID it doesn't know**

An unfamiliar model ID such as `my-proxy-model` does not stop Claude Code from sending the request; the ID is passed along as the user configured it. Since v2.1.233, Claude Code also records the event, provided no entry in the `modelOverrides` setting maps the ID to a recognized model. Earlier versions wrote nothing. The record is a single line carrying the `[claude-code:unrecognized_model]` prefix:

```text
[claude-code:unrecognized_model] {"model":"my-proxy-model","query_source":"sdk"}
```